**How do I find out whether a published saving is real for my Claude API project?**

*Anthropic's numbers look nice, but my workload is my workload.*

Test it in a validation loop against your own eval, the check that scores your project's outputs. Once an eval exists, the cost levers become a hillclimb. Make one change, such as adjusting effort, and run it against the eval. Keep the change or revert it based on the result, then move to the next lever. Changing a single thing per round lets you attribute the outcome to it. Published figures are directional rather than guarantees, and this loop is what turns an estimate into a number that is true for your project.